A product manager at a travel startup wants the Slack assistant to lead a small team of helpers, with a separate agent for research, rather than doing every job alone.

The multiagent extension in the Slack × Claude Managed Agents quickstart (anthropics/claude-quickstarts) sets up a coordinator with a subagent roster. The roster is declared in `agents/slack-assistant.md`:

```
multiagent: {type: coordinator, agents: [./<other>.md]}
```

Here `<other>` is the name of another agent file; in this quickstart, an additional agent is one more `agents/<name>.md`. The roster refers to the subagent by file path. `ant apply`, the `ant` CLI command that provisions these files, resolves that path and pins the version. The quickstart's CLAUDE.md has Claude offer this extension once the base bridge works.